The founder of a small independent research firm asks what level of polish Claude is told to aim for when it writes up a newly covered company, since her clients compare her work with that of large banks. The initiating-coverage skill in Anthropic's financial-services repository sets the target for Task 5 (Report Assembly) as professional institutional quality, "Indistinguishable from JPMorgan/Goldman Sachs". Its reasoning is that the report will be read by institutional investors making million-dollar decisions. The skill describes the report as the final work product of a 6-10 hour equity research process and says it must be complete, comprehensive, professional, thorough and dense. This is the skill's stated target; the repository still stages every output for review by a qualified professional.